An engineer browsing the self-hosted sandbox example in anthropics/claude-quickstarts finds a Markdown file of instructions for an agent and wants to know who wrote it and when it applies. The file is `policy_advisor.md`, in `managed-agents/self-hosted-sandboxes/openshell-policy/sandbox/openshell-skills/`. It is NVIDIA OpenShell's policy advisor guide, copied unmodified from OpenShell v0.1.2 under the Apache License 2.0. It is meant for use when OpenShell blocks a network request and the response or logs say `policy_denied`.

The folder's README explains why the repository carries a copy. OpenShell's supervisor installs the guide files at `/etc/openshell/skills/` itself, but under the 0.1.2 docker driver they never arrive, so the sandbox image copies them there instead. Anyone running a different OpenShell release should replace them with the same files from that release.